**MCP prompts**

Prompts in the Model Context Protocol (MCP) define a set of user and assistant messages that clients can use. An MCP server holds the definition of each prompt, and an MCP client can request it at any time. What the client gets back is the prompt's messages, formatted and ready for the AI model, with any client-supplied arguments filled in.